**I assumed I could make a Cloud KMS key and plug it into Claude right away. Does anything have to be enabled on the Anthropic side first?**

Three organization-level conditions have to hold in Claude before you set up customer-managed encryption keys (CMEK) with Google Cloud KMS:

1. CMEK is turned on for your organization.
2. The Compliance API is on.
3. Anthropic has approved your organization for Access Transparency.

The third item is Anthropic's approval, so creating a key in Google Cloud doesn't satisfy it. All three conditions apply whichever product will use the key: Claude Platform, Claude Enterprise, or Claude Models on Google Cloud (Anthropic managed). Check them before you start on the key ring and key.